A support lead at a home-repair estimating service needs two scripted answers for prospects who can't connect while a renamed app awaits Anthropic's decision: one for a yes and one for a no.

The service uses a Linked billing app, part of Claude Platform OAuth (beta), to bill Claude API requests to organizations that customers link. The review of a change to a live app ends in one of two ways.

With approval, the app is live again. Any eligible customer can link, the Claude Console hides the **Test users** list, and the testing cap rules end, so a monthly spend cap of $50 USD or less is no longer required.

Without approval, the status becomes **Not approved** and the restrictions continue: only test users can link, under the testing cap rules. The team then contacts Anthropic support to request another review. Apps of organizations with invoiced billing skip review.